**Self-test: prompting and configuring Claude Fable 5.2 coding agents**

**1. An agent meets a failing tool, then a directory whose access was intentionally withheld. How does Anthropic's suggested "Finishing work" system prompt treat each?**
The failing tool is an ordinary obstacle, to be diagnosed and worked through. The withheld access is a deliberate blocker, like a safety guardrail or a file marked not to be touched. The model should leave it alone, report plainly what it found, and seek another safe way to finish. The prompt is a starting point that you adapt.

**2. Your prompt never mentions ownership, and the agent copies a helper that already exists. Is that surprising?**
No. In Anthropic's testing on small coding tasks, Claude Fable 5.2 tended to add to the existing structure, duplication included, when ownership went unstated or the code was presented as someone else's. Told that the code base was its own, it often consolidated duplicates and sometimes made related fixes unprompted.

**3. Which sentence encourages structural improvement, and at what price?**
"You are the owner and long-term maintainer of this codebase, and its design is up to you." On those small tasks, consolidation rose from under 10 percent of runs to about 75 percent. Output tokens grew by about 70 to 80 percent, and unrequested changes appeared.

**4. The user owns the code and wants minimal edits. Can a scope rule offset that sentence?**
No, omit the sentence. With "No drive-by refactors, renames or cleanups" earlier in the prompt, Claude Fable 5.2 still consolidated duplicates in more than half of runs.

**5. How do you surface the progress updates written between tool calls?**
Set `thinking.display` to `"updates"` (beta, `thinking-display-updates-2026-08-18` header) for a short summary of each, or to `"summarized"` to add summarized reasoning. Then render the non-empty `thinking` blocks.